**Headless hillclimb run, nobody watching chat. Where do per-round results end up?**

Look at the top of `narrative.md`. In the `/claude-api hillclimb` loop for improving a Claude app against an eval, the status table is written there after every round and kept current. That table is the per-round record: one row per round, covering the change made, the test and train scores, and the performance and cost figures.

Because it is a file on disk, the record exists even when the run is headless and no chat message gets read. The chat update is a separate step, a one-line headline that follows the table write.